A sales enablement administrator at a medical-supplies distributor handles setup for whatever her colleagues adopt. The government sales team wants a new plugin for Claude, and she asks which of its tools concern products, filters and adding teammates.

The Pursuit plugin in the Claude marketplace lists nine such tools among its 24. The product tools are `create-product`, `list-products` and `update-product`. The filter tools number five: `list-filter-options` stands alone, while `list-persona-filter` pairs with `manage-persona-filter` and `list-authority-level-filter` pairs with `manage-authority-level-filter`. The ninth tool is `invite-user`.

The naming follows a pattern she can use when taking inventory: persona filters and authority-level filters each have one list tool and one manage tool, and products have create, list and update tools. Pursuit's listing on claude.com provides the names without descriptions.